`workspace_id` is a conditional field in the Workload Identity Federation token exchange (`POST /v1/oauth/token`) on Claude Platform. It takes a tagged `wrkspc_...` ID and names the workspace that the minted token is scoped to. The Anthropic SDK reads the equivalent setting from `ANTHROPIC_WORKSPACE_ID`. The value is required if the federation rule evaluated in the exchange is enabled for all workspaces or for more than one. Leaving it out makes the server select the single workspace that the rule is enabled for.

```bash
export ANTHROPIC_WORKSPACE_ID="wrkspc_..."
```